**When does Claude Opus 4.5 go away, and what replaces it?**

*Our backend still calls `claude-opus-4-5-20251101` on the Claude API. How long do we have, and which model should we switch to?*

You have until January 22, 2027. Anthropic deprecated Claude Opus 4.5 on November 23, 2026, which means the model still works but is no longer recommended, and January 22, 2027 is its retirement date on the Claude API. Once it is retired, the Messages API answers requests for it with a 404 `not_found_error`.

Anthropic recommends two possible replacements: `claude-opus-5-6` (Claude Opus 5.6) or `claude-opus-5-5` (Claude Opus 5.5). Test your application against the new model well ahead of January 22 so the switch is finished before requests start failing.